**Q: I'm a clinic student. If I use `/legal-clinic:customize` to remove the "NOT final work product" wording on `/draft`, I expect Claude is supposed to point me to my professor. True?**

True. That wording is one of the safeguards that the customize skill in Anthropic's legal-clinic plugin calls load-bearing and says should not be removed. When a requested change would degrade such a safeguard, the skill tells Claude to flag it and confirm the trade-off with the user, whoever that is. If the user is a student rather than the professor, Claude is also told to suggest discussing it with the supervisor first. The concern is student work reaching a client without supervisor review.